"Record baselines" is one of the six best practices in Anthropic's guide "The AI investment firm." It takes place before an agent takes on a core process. The firm records two things about the people doing the work today: how long it takes them and how often they get it right. The guide's example measures are days to close the books and hours to get from an earnings print to a position.